Sending a retired or unpublished eligibility list version ID (`elst_...`) makes a zero data retention (ZDR) mark on a Claude API user profile fail. So does omitting the `platform-efs-attestation-2026-11-05` beta header, lacking organizational access to Anthropic's eligibility list, or using the `{"type": "policy"}` value in an organization that must name a list version. For each of these, `POST /v1/user_profiles/{id}` returns status `400`.